**Q: I'm new to closing a month. Where does the small-business plugin's close packet tell me what still needs fixing?**

A: Look at the Action Items sheet in the xlsx workbook. Anthropic's month-end-prep skill uses it to list any open flags from the month-end checklist. It has five columns: Category, Date (the transaction date), Amount (in the business's currency), Vendor / Customer, and Description, which says what's wrong and what to do.

The Category is one of four: Needs Attention (for uncategorized or unreconciled items), Missing Receipt, Duplicate or Reconciliation Flag.

When nothing is open, the sheet shows a single row reading "No open action items — books are clean."